To upload a new plugin or alter what is inside one, a developer turns to the Plugins API on Claude Platform. Deciding which plugins Claude loads in Slack is a different task. If you want that list under version control, need a pipeline to give a team a plugin, or must make a plugin stop loading, the right tool is the Claude Tag API's Bundle plugins endpoints, in beta for Claude Enterprise organizations. A Bundle gives Claude tools in the Slack channels and workspaces where it is attached.